S&P - Deterministic Retrieval has two tools named for security identifiers: `get_cusip_from_identifiers` and `get_isin_from_identifiers`. CUSIP and ISIN are two kinds of identifier for securities. Both tools appear among the 22 that the plugin's Claude marketplace listing shows. The plugin is built by Kensho and provides structured, API-driven access to S&P Global data.